**Memory tool and zero data retention**

*A tool that saves files across sessions sounds incompatible with ZDR. Is Claude's memory tool excluded?*

It isn't excluded. The memory tool on Claude Platform is eligible for zero data retention (ZDR), although restrictions apply to Covered Models, so check whether the model you use falls in that category. As for the saved files, memory storage is client-side. Claude requests operations such as creating or reading a file, and your application performs them against storage on your own infrastructure. The memory lives entirely in your application, which puts retention of that data under your control: you decide where the memory files are stored and how long they are kept.